**Code review: TypeScript and Go entrypoints for Managed Agents self-hosted containers**

A team runs Claude Managed Agents (beta) in a self-hosted environment, with one container per session and memory stores attached. Memory stores are file collections held by Anthropic, which the SDK's `EnvironmentWorker` downloads under `/mnt/memory/` and syncs back. The TypeScript entrypoint came up for review in this form:

```typescript
await new EnvironmentWorker({ client, workdir: "/workspace" }).handleItem();
```

*Comment 1: nothing turns a stop signal into cancellation.* The worker installs no signal handlers of its own. Pass an abort signal and trigger it on both signals:

```typescript
const controller = new AbortController();
process.once("SIGTERM", () => controller.abort());
process.once("SIGINT", () => controller.abort());
await new EnvironmentWorker({ client, workdir: "/workspace", signal: controller.signal }).handleItem();
```

*Comment 2: the Go image is already correct.* It derives a context from the signals and hands that context to the worker:

```go
ctx, stop := signal.NotifyContext(ctx, os.Interrupt, syscall.SIGTERM)
defer stop()
environments.NewEnvironmentWorker(client, environments.EnvironmentWorkerOptions{Workdir: "/workspace"}).HandleItem(ctx, environments.HandleItemOptions{})
```

*Comment 3: the orchestration script kills containers to stop them early.* A killed worker never uploads the agent's latest memory edits. Send SIGTERM instead, which both entrypoints now convert into cancellation, and the upload to the store still happens.

*Comment 4: the host bind mount for the memory directories can go.* The only requirement on the image is that `/mnt/memory` be writable. Changed files are uploaded before the sandbox exits, and throwing the sandbox away removes any leftovers with it.